**Hi! I'd rather not have Claude Code add its attribution to my commits and pull requests. Is there a single switch? My team shares a settings file, if that matters.**

There is, and the sharing does matter. Claude Code 2.1.281 (September 23, 2026) added a boolean form of the setting in `settings.json` that hides all commit and PR attribution:

```json
{
  "attribution": false
}
```

The catch is that older CLI versions skip a settings file that holds this value, so a teammate on an earlier version would lose that file's other settings too. In files shared across versions, keep the object form of `attribution` instead. Each person can run `claude --version` to check which version is installed.